**Does Anthropic host the desktop for computer use?**

I assumed that adding `computer_toolset_20260801` to my Claude API request would start a desktop on Anthropic's side. So whose screen is Claude supposed to be looking at?

**Answer:** Yours. The computer use tool is a client toolset, which means your application runs every call in an environment you control. Setting up that computing environment is the first implementation step, and you have two options: create a virtual display, or connect to a display that already exists. The typical setup uses Xvfb (X Virtual Framebuffer) or similar technology. Once the display is available, your action handlers (the functions that carry out calls such as `screenshot` and `left_click`) capture images from it and send input to it.